**Remote MCP server tools and Claude plugin releases**

A remote MCP server holds the tools that a Claude plugin's connector gives Claude, and the developer hosts it apart from the plugin package. When the developer adds a tool to the server later, that tool reaches every plugin that references the server. The plugins don't need a new release for the added tool to arrive.